**The prompt in `!fork` is required**

Claude Tag's `!fork` command, which continues a Slack thread's conversation in a new thread, always needs a prompt after it. The prompt is not optional in either form of the command. It also kicks off the new thread: Claude begins working on it there right away. The command is sent from a public-channel thread that Claude is part of, and the prompt comes last, after the channel mention if one is given.

```text
@Claude !fork <prompt>
@Claude !fork #channel <prompt>
```